ShopifyQL is Shopify's query language, and sophisticated analytics queries on Shopify typically require deep knowledge of it. Shopify's Andrew McNamara explained: "A lot of merchants would have to really learn how to use ShopifyQL and get pretty deep into it to get insights they needed." Anthropic's Shopify case study describes this as a significant barrier between merchants and data-driven decisions, one that Sidekick, Shopify's AI-enabled commerce assistant, was meant to address.